**How to build and share customer personas with Claude**

1. **Gather evidence of real behavior.** Collect material in which customers describe their problems and discuss competitor solutions. Add the support questions asked most often, the peak times when people look for help, and anything showing which features customers do and do not mention.

2. **Supply the required context.** In the Claude app, upload your research files, for example interview transcripts as a PDF and a file of survey responses. Then enable access to your CRM (customer relationship management system), like HubSpot, and to your customer service data, like Intercom, so that Claude can analyze patterns across all of them.

3. **Write the request.** Tell Claude what you are trying to understand about your customers. Ask for data-driven personas with journey maps that show where people struggle. Request an interactive artifact, an explorer in which you can click through each persona's journey, goals, frustrations and real quotes, and say that it should be professionally designed because it will be shared. Close with an instruction such as: "Take time to analyze thoroughly, outline carefully, and validate your work."

4. **Open the real file before giving feedback.** The preview in the chat is a simplified version of what Claude made. The artifact itself can hold formatting, features and design elements that the preview leaves out, so look at it in full before asking for changes.

5. **Ask for a written version.** Claude can turn the analysis into a narrative report that leadership reads asynchronously, with no need to explore the artifact. Ask it to include the behavioral segments, what each segment needs, the friction points in the journey and specific recommendations for the product roadmap.